Whether Anthropic or Microsoft does the hosting, API access to Claude on Microsoft's platform can fall under Anthropic's Business Associate Agreement (BAA), provided the HIPAA configuration is enabled. Teams choosing this route should expect some features to be missing, and the Compliance API is one example. The offering is Claude in Microsoft Foundry, meaning the Claude API accessed through Foundry.